**How Anthropic reads an Inference hooks verdict response**

The verdict response is what an AI security server sends back when Anthropic calls it under Inference hooks, a feature for Claude Enterprise organizations only. Anthropic applies these rules to it:

- At most 64 KiB of the body is read.
- The body has to be uncompressed.
- Redirects aren't followed.
- Cookies are ignored.
- Fields that Anthropic doesn't recognize are ignored.

The last rule means the JSON can be a richer object, holding the server's own fields next to `action`, `deny_reason` and `reference_id`.